A lab manager is building the group's shared calendar and wants recurring check-ins that keep project plans from going stale. The Living Documents Protocol answers this. It belongs to Skill 9, the Meta-Framework of the scientific-problem-selection skill in Anthropic's bio-research plugin, and it schedules upkeep for planning documents that are meant to change as the researcher learns.

Monthly, the researcher updates the Decision Tree (Skill 5), logs adversities and responses (Skill 6), notes new papers or competition, and adjusts the timeline if needed.

Quarterly, the researcher reviews the Risk Matrix (Skill 2) and marks which assumptions have been tested, reassesses impact (Skill 3) to see whether the evaluation has changed, checks that the Parameter Strategy (Skill 4) is still optimal, and updates the Integrated Plan (Skill 8) to keep it current.